A geography teacher wants sample material for a classroom demo in which each city gets its own Claude-powered helper, so each city's text must stay apart.

The Claude Cookbook recipe "Multi-document agents" (published March 2, 2024) uses the Wikipedia pages for Toronto, Seattle, Chicago, Boston and Houston. Its Python code requests each page's plain-text extract from the Wikipedia API at `https://en.wikipedia.org/w/api.php` and saves it as `data/{title}.txt`. LlamaIndex's `SimpleDirectoryReader` then loads the files one at a time:

```python
from llama_index.core import SimpleDirectoryReader

wiki_titles = ["Toronto", "Seattle", "Chicago", "Boston", "Houston"]
city_docs = {}
for wiki_title in wiki_titles:
    city_docs[wiki_title] = SimpleDirectoryReader(
        input_files=[f"data/{wiki_title}.txt"]
    ).load_data()
```

Because `input_files` names a single file per pass, `city_docs` holds one entry per city, ready for that city's own indexes and agent.